Typed models come first for a backend developer at a veterinary clinic chain, who wants one class that can hold any Claude event, whether someone started a chat or uploaded a file. Which properties can be counted on?

In the Compliance API Activity Feed, each element of the `data` array is an Activity object, and all of them share six top-level fields:

- `id`: a string that uniquely identifies the activity.
- `created_at`: the moment it occurred, as an RFC 3339 string.
- `organization_id` and `organization_uuid`: the organization scope, each a string or `null`.
- `actor`: who or what performed it.
- `type`: the kind of activity, for example `claude_chat_created`.

Everything beyond those six depends on `type`. Chat events add `claude_chat_id`, and file events add `claude_file_id`. The class therefore gets six fixed properties plus a flexible map for the type-specific fields.